**Work that should outlast a session in the Claude Desktop app**

For something that has to keep running after a session is over in the Claude Desktop app, a scheduled task is the option that continues, whereas a loop stops with the session. On January 5, 2027, Claude Code 2.1.359 made Claude point this out in the case where cloud scheduled tasks are unavailable. The command that received the added explanation, and that ends along with its session, is `/loop`.